A research engineer, Hana, records every request her agent sends and wants to keep her own conversation loop while Claude controls a virtual desktop.

The computer toolset (`computer_toolset_20260801`) in the Anthropic Python SDK works without the tool runner. She passes `desktop`, her `BetaAbstractComputerToolset20260801` subclass instance, in the `tools` of `client.beta.messages.create()`. From the reply she picks the `tool_use` blocks that belong to the toolset and answers each one with `desktop.tool_result(tool_use)`.

```py
message = client.beta.messages.create(
    model="claude-sonnet-5-6",
    max_tokens=1024,
    tools=[desktop],
    messages=messages,
)
uses = [b for b in message.content if b.type == "tool_use" and b.toolset_name == desktop.toolset_name]
```

A refusal or failure comes back as a result marked `is_error`. Once Hana sees one, her loop must not run the turn's later computer actions, though each skipped `tool_use` still needs an error result of its own.